**Q: What do I get back after handing Claude Cowork an audit folder? Only renamed files?**

More than that. Claude Cowork, in the Claude desktop app, reviews the entire folder, produces a rename mapping organized by control area, identifies coverage, and flags potential gaps. Its report can include a document inventory by type, with counts for policies, procedures, contracts and agreements, evidence and logs, and training records. It can separate well-covered control areas from thin ones, for example 28 documents for Access Control against 6 for Data Backup & Recovery. Specific gaps can be named too, such as no evidence of incident response testing or tabletop exercises, or no restoration test evidence for backup and recovery.